Cloud account linking is required for a platform that sends user profile IDs to Claude Models on Google Cloud (Google managed) or Amazon Bedrock. User profiles are the Claude Platform records that identify each end customer's traffic. Linking an AWS account or Google Cloud project lets Anthropic tie the IDs on its requests to the platform's user profiles. Without it, the Anthropic programs that apply to a profile have no effect on requests from that account or project.